**The Zoom Plugin's Two Documented MCP Servers**

The Zoom plugin, kept at `partner-built/zoom-plugin` in the anthropics/knowledge-work-plugins GitHub repository, is a Claude plugin for planning, building and debugging Zoom integrations. It bundles connectors to Zoom servers that speak MCP (Model Context Protocol), through which a client discovers and calls named tools. The plugin's tool reference is based on the documented and observed tool surfaces of two endpoints:

- `https://mcp-us.zoom.us/mcp/zoom/streamable`
- `https://mcp.zoom.us/mcp/docs/streamable`

Work is split between a main server and a Docs server. The main Zoom MCP server exposes four tools: `get_meeting_assets`, `search_meetings`, `get_recording_resource` and `recordings_list`. Zoom Docs have their own dedicated server in the plugin, `zoom-docs-mcp`, whose documented tools are `create_file_with_content` and `get_file_content`. Older examples sent Docs creation through the main `zoom-mcp` server, and the reference warns against relying on them.

A tool may appear under a longer name in a client's interface, because some MCP clients add a namespace, meaning a prefix that identifies the server. Two such displayed names are `zoom-mcp:recordings_list` and `zoom-docs-mcp:create_file_with_content`. The reference treats the raw server tool names, without the prefix, as authoritative.

The written reference also defers to the servers themselves. No dedicated Zoom utility tool handles discovery; it happens through the MCP protocol's `tools/list` call. The live `tools/list` response is the authority on which tools currently exist and on their schemas, the definitions of each tool's parameters. Anyone who needs to confirm whether the tool list has changed is directed to run `tools/list` again.